A paralegal at a footwear company opens a letter demanding that the company stop using a logo within a set number of days. Her general counsel asks which dates matter, and she is not sure the date in the letter is the only one.

The `/ip-legal:cease-desist` skill, part of the ip-legal plugin in Anthropic's claude-for-legal repository, addresses this in receive mode, which triages an incoming cease-and-desist letter. Its deadline triage step (Step 5) tracks three kinds of deadline. The first is the date the sender stated. The second is the recipient's own internal decision deadline. The third covers legal deadlines: the statute of limitations on any underlying claim, contractual cure periods, and forum-specific timelines. She starts receive mode with the letter's path:

```
/ip-legal:cease-desist --receive ~/Downloads/incoming-cd-acme.pdf
```

All three kinds appear under the Deadlines heading of the triage memo.